**Am I right that I can skip Promptfoo's init step for the claude-cookbooks summarization eval?**

Yes. The summarization evaluation in Anthropic's claude-cookbooks repository does not require you to run `npx promptfoo@latest init`. Its `evaluation` directory, under `capabilities/summarization`, already contains an initialized `promptfooconfig.yaml`, the configuration file that drives the Promptfoo evaluation. Once the prerequisites and your API key are set up, you can change into that directory and pass the existing file to the eval command:

```
npx promptfoo@latest eval -c promptfooconfig.yaml --output ../data/results.csv
```